Metadata configuration is the section under "Manage SSO" where the certificate of a SAML single sign-on connection is updated in Claude (Team and Enterprise plans) or Claude Console. The admin finds that section, clicks "Edit," and updates the certificate information. OpenID Connect connections are handled differently because they don't use a certificate: the admin replaces the expired client secret with the new one from the Identity Provider.